Sofia coaches a debate club and wants each opinion piece reduced to a record: who wrote it, its subjects, a short recap, and scores for how well it holds together and persuades. She currently fills a spreadsheet by hand.

The article summarization example in the April 2024 Claude Cookbook recipe on JSON extraction with tool use covers those fields. Using the Anthropic Python SDK and `claude-haiku-5-5`, it defines a custom tool named `print_summary` whose `input_schema` has five properties:

- `author`: string
- `topics`: array of strings
- `summary`: string
- `coherence`: integer, 0-100 inclusive
- `persuasion`: number, 0.0-1.0 inclusive

The two scores use different types and scales, so Sofia should read them separately; the sample run gave 70 and 0.7. The tool call's input is stored as `json_summary` and printed with indentation:

```python
print(json.dumps(json_summary, indent=2))
```